To value companies against peers, Enterprise Value (EV) is divided by last-twelve-months (LTM) revenue and by LTM EBITDA, and Market Cap is divided by Net Income to give the P/E Ratio. These three are always included. When the data exists, two more can follow, one based on free cash flow (FCF) and one on growth:

```excel
FCF Yield: =[LTM FCF]/[Market Cap]
PEG Ratio: =[P/E]/[Growth Rate %]
```

These are the formulas that Claude is given by the comps-analysis skill, which belongs to the market-researcher plugin in Anthropic's financial-services repository on GitHub.